**Q: I clicked Install on a marketplace plugin in Cowork and assumed its connector would be hooked up automatically. Claude still can't reach the service. What did I miss?**

One step is left. Selecting a plugin in a Cowork marketplace and clicking **Install** installs the plugin, but it doesn't add any connector or sign you in to one. Connectors are the MCP servers that give Claude access to an external service, and they're set up separately.

Go to **Customize** in the sidebar, select **Plugins**, open the plugin you installed, and switch to its **Connectors** tab. From there, add or connect each connector the plugin includes. If it bundles several, each needs to be handled individually.